On Monday, a market analyst opens Claude Desktop and finds none of last week's sessions, skills or plugins. Over the weekend, his company's administrator rebuilt the device profile and generated a fresh identifier for the organization.

That identifier is `deploymentOrganizationUuid`, a managed configuration key of Claude Desktop on 3P (third-party deployments). It holds a UUID that the administrator generates, and users' local data is stored under it. Changing the value leaves data behind: sessions, skills and plugins stored under the previous value do not move to the new one. The analyst's work remains under the old UUID while the app now uses the new one.

An administrator who rebuilds or migrates a profile should copy the existing UUID into the new configuration instead of generating another.